**We'd like to automate some of our processes in monday, but I'm nervous about taking people out entirely. How do you set up an automation, and can humans stay involved?**

Humans can stay involved, and you choose where. In monday, you build an AI workflow from a simple description and then decide the points at which people step in. monday's Claude Marketplace listing presents this capability under the heading "Automate any process, end to end" and says the result is that "you scale with full control." The reach of "any process" and the promise of full control are the listing's claims. The listing separately says that the customer decides what AI can access, sign off on and spend.